**My typed parser crashes: token present, `fallback_has_prefill_claim` absent**

*I modeled it as a required boolean. Also, does `true` force me to continue the partial answer?*

Make the field optional. With Claude's fallback credit (beta), `stop_details.fallback_has_prefill_claim` can be missing on some cloud platforms even while `fallback_credit_token` has a value, so the parser has to accept its absence.

As for `true`, it usually leaves you a choice, because the unchanged request also redeems the token. The exception is a refusal that came after server or MCP tools ran. Then the unchanged request doesn't redeem. When server tools ran and the retry didn't continue the response, the outcome's reason is `continuation_only`, and the fix is to add the refused `content`.